An IT generalist at a publishing house copied a sample Terraform configuration for her company's Claude setup. One line contains a long string of zeros, and she needs to know what belongs there and where to find it.

That line is the `organization_id` argument of the Anthropic Terraform provider. It sits in the `provider "anthropic"` block, and the provider's README shows it with a placeholder value:

```hcl
provider "anthropic" {
  organization_id = "00000000-0000-0000-0000-000000000000" # From Organization settings in the Claude Console
}
```

As the comment says, the real value comes from Organization settings in the Claude Console. She opens those settings, copies her organization's ID, and puts it in place of the zeros. The credential is a separate step in the README: she sets one up, for example by logging in with the `ant` CLI, and then runs `terraform init` and `terraform apply`.